Anyone comparing their own bill with Anthropic's prompt cache duration figures for Claude Fable 5.2 needs to know the effort level behind them, because effort trades cost for intelligence. Anthropic did not lower or raise it for that triage measurement. The job ran at the level the model uses by default on the Messages API, and for Claude Fable 5.2 that level is `high`.